**Pre-migration checklist: switching Claude Managed Agents sessions to a self-hosted environment**

Before pointing existing session code at an environment of type `self_hosted` in Claude Managed Agents (beta, `anthropic-beta: managed-agents-2026-04-01`), check each item below. A resource here means something attached to a session: a `file`, a `github_repository` or a `memory_store`.

**1. Find every call to `client.beta.sessions.resources.add`.**
This Python/TypeScript method (named `add`, not `create`) sends `POST /v1/sessions/{session_id}/resources` and attaches a `file` or a `github_repository`. Self-hosted environments reject both types, so these calls cannot carry over.

**2. Confirm which resource types remain.**
A self-hosted session accepts `memory_store` and nothing else.

**3. Check when the memory store is attached.**
The only moment is session creation (`POST /v1/sessions`). This rule is not specific to self-hosting: `memory_store` resources are attached at create time in any environment, and the resources endpoint does not add them later. Code must know its memory stores before it creates the session.

**4. Add queue monitoring.**
Self-hosted environments have a work queue. WorkQueueStats reports its depth, pending items and workers, and authenticates with `x-api-key`:

```
GET /v1/environments/{environment_id}/work/stats
x-api-key: <key>
anthropic-version: 2026-10-21
anthropic-beta: managed-agents-2026-04-01
```

The Python/TypeScript method is `client.beta.environments.work.stats`.

**5. Give operators a way to halt work.**
StopWork, `POST /v1/environments/{environment_id}/work/{work_id}/stop`, stops a work item that has been claimed. It also uses `x-api-key` authentication, and the SDK name is `client.beta.environments.work.stop`.